**First-party compaction in Anthropic's API**

Anthropic's first-party API includes a robust, tested version of compaction, the strategy of summarizing a conversation that nears the context window limit and continuing from the summary. It provides three things. Compaction triggers automatically at a token threshold. It uses a typed content block that slots natively into the conversation. It also handles tool-use pairing correctly.